**We gave someone a special cap for a project that has ended. How do I put them back on whatever everyone else gets?**

Delete their override with the Claude Enterprise Admin API (public beta, Enterprise organizations with usage credits enabled), using a key with the `write:spend_limits` scope. The member then falls back to the inherited limit: seat tier, group, or organization default.

```bash
curl -X DELETE "https://api.anthropic.com/v1/organizations/spend_limits/spl_01RsTuVwXyZaBcDeFgHiJk" \
  -H "x-api-key: $ANTHROPIC_ADMIN_KEY"
```

A successful call returns:

```json
{ "type": "spend_limit_deleted", "id": "spl_01RsTuVwXyZaBcDeFgHiJk" }
```

The ID must belong to a per-user override. Passing a seat-tier, group, or organization-level row returns 400 "Only per-user spend limits can be deleted via this endpoint."